**Looping over `client.messages.batches.list()` keeps pulling more pages. Can I read only the items that the first call returned?**

Yes. In the Anthropic Python SDK, iterating over the list result walks through all pages of a paginated Claude API list. To stay on one page, keep the returned page object and read its attributes. `data` holds the items on that page, and `last_id` is the cursor for the next page.

```python
from anthropic import Anthropic

client = Anthropic()

first_page = client.messages.batches.list(limit=20)

for batch in first_page.data:
    print(batch.id)

print(f"cursor for the next page: {first_page.last_id}")
```

In async code, write `first_page = await client.messages.batches.list(limit=20)`. The `data` and `last_id` attributes are then read the same way.